The setup step named **Turn on file checks (beta)** is also where Microsoft Purview sensitivity label screening is added to Inference hooks for a Claude Enterprise organization. The step has the organization add rules to its AI security server for the file frame, the message sent for each covered upload. One of those rules reads `file.sensitivity_labels.type`. The organization's own policy maps each of the four answers to allow or deny, and it must cover `not_checked` and `unreadable`. Update the server before turning on **Check files**, since a server that allows unknown frame types allows every file.